**Q: We suspect something in our stack rewrites old turns, and it only happens with real users. Can the Claude API point out where, without us altering what the model sees?**

Yes. Add one beta header to production requests and leave `thinking.block_binding` unset:

```http
anthropic-beta: thinking-binding-controls-2026-08-01
```

On models with preserved thinking (Claude Fable 5.1, for example), a replayed thinking block is checked against the conversation that produced it. With only the header, the API records that check and the model receives exactly what it would have received anyway. Requests that get no error list each failing block in `input_transformations` as `thinking_mismatch_allowed`. That makes it the zero-risk way to locate history edits in live traffic.

It won't tell you what enforcement costs. For that number, set `block_binding` explicitly, and do so on a test slice.